What goes into a Claude model and what comes out of it can have a different processor than the billing and identity metadata around those requests. That split applies on Claude Platform on AWS: inference inputs and outputs have Anthropic as their data processor, while billing and identity metadata go to AWS under the marketplace model. The data use terms that govern these customers are Anthropic's.